A tooling lead at a game studio has written her own skills for Claude Code, Anthropic's agentic coding tool. She wants the model to stop seeing the skills and commands that ship with the product, so that they are out of its view while it works on the studio's code.

Claude Code 2.1.169 added two controls for this. One is a setting, `disableBundledSkills`. The other is an environment variable, `CLAUDE_CODE_DISABLE_BUNDLED_SKILLS`. They hide three things from the model: bundled skills, workflows and built-in slash commands. She should note the full reach before turning either on, since the effect covers workflows and built-in slash commands in addition to the skills named in the identifiers. She can pick the setting or the environment variable according to how the studio configures its machines.